Whether a link shared from the standalone Claude Design site keeps working depends on how it was made. A temporary public link lasts roughly an hour and then expires by itself. A link to a page that is already an artifact in Claude is untouched by the site's closure on December 14, 2026, and that is the case for pages published with the "Publish as artifact" option.